**Q: We use Stripe, Xero, and Expensify. What's each one supposed to add in Claude for Small Business?**

Each has a partner statement in Anthropic's announcement of new Claude for Small Business workflows and integrations, so these are the partners' claims. Stripe's integration is described as helping owners delegate day-to-day financial work, such as monitoring cash flow and following up on invoices, "while staying in control of every decision."

The statement about Xero says owners get a real-time source of truth on their numbers right in the conversation. Expensify is said to code and match transactions the moment they hit, and to catch anything outside policy before it becomes a problem.